**Got a `fdrl_...` ID. Which URL shows that one rule, and which edits it?**

One URL serves both purposes, and the HTTP method picks the action. For a single Workload Identity Federation (WIF) rule in the Claude Admin API:

```
GET  /v1/organizations/federation_rules/{rule_id}
POST /v1/organizations/federation_rules/{rule_id}
```

`GET` reads the rule and `POST` updates it. The host is `https://api.anthropic.com`, and each request needs the API version header and an OAuth bearer token with the `org:admin` scope; Admin API keys are not accepted, even for the read. Updates have a further limit: an OAuth caller can modify only rules whose `oauth_scope` is `workspace:developer` or `workspace:inference`. Any other rule has to be changed in the Claude Console.